**Repeat budgets vary by workload; the entry cell does not**

Two Claude apps with opposite workload profiles enter an eval-driven cost search by the same rule: start at low effort on the highest cost-plausible new-generation model tier. What differs is the placement of eval repeats. An output-heavy, multi-turn, effort-sensitive app concentrates them on the top tiers at low effort, while an input-heavy, single-shot, effort-flat app saves them for the bottom tiers. That allocation is the job of the round-0 diagnostic, which has no say over where the staircase walk starts.